**Migration checklist: changing the model behind a Claude API coding agent**

Effort is the Claude Platform setting that trades cost for intelligence on a request, and each model has its own default. If an agent leaves effort unset, a change of model can also change its effort level. Work through these steps before switching.

1. **Record the default on both sides.** Claude Opus 5.5 defaults to `medium`. Claude Sonnet 5.5 and Claude Fable 5.1 default to `high`, and `high` is also Claude Fable 5.2's default on the Messages API.

2. **Decide whether you are comparing defaults or equal settings.** Anthropic's internal agentic-coding benchmark shows why this matters. Default against default, with no advisor model, Claude Sonnet 5.5 solved 77.8% at $0.33 USD per attempt and Claude Opus 5.5 solved 86.6% at $0.84. That is a gap of about 9 points, with Sonnet 5.5 at roughly two fifths of the cost. It compares Sonnet 5.5 at `high` with Opus 5.5 at `medium`.

3. **Look at the equal-setting view as well.** With every model alone at `high`, the order was Claude Fable 5.2 (93.5%), Claude Opus 5.5 (88.4%), the released Claude Fable 5.1 (85.7%, or 317 of 370 tasks, on October 7, 2026), and Claude Sonnet 5.5 (77.8%). Opus 5.5 had five attempts per task, and the other three had one.

4. **Check that the benchmark resembles your work.** It consists of 370 repository tasks, each graded by the repository's own tests, run through a plain API agent with a 128,000-token output cap. That cap cut off none of Claude Sonnet 5.5's attempts on September 24, 2026, so truncation does not explain its score.

5. **Run your own tasks on the new model,** and write the effort level next to every result.